**Pre-merge checklist for tool code in the Anthropic Go SDK**

Run through these items before merging a Go change that sends tools to the Claude API through `client.Messages.New`.

1. **Is each tool inside the union?** The `Tools:` slice holds `anthropic.ToolUnionParam` values. Your own tool, described by a `ToolParam`, goes in the `OfTool` field. A tool that Anthropic defines goes in the `Of*` field that corresponds to it.

```go
tools := []anthropic.ToolUnionParam{
    {OfTool: &addTool},
    {OfBashTool20250124: &anthropic.ToolBash20250124Param{}},
}
```

2. **Are the empty braces intentional?** They usually are. On Anthropic-defined tool params, `Name` and `Type` are `constant.*` types, and their zero value marshals correctly, so `{}` is a complete declaration.

3. **Does any tool-search param have empty braces?** That is the case to flag. On the two tool-search params, `Type` is a string enum that the caller has to set. The regex variant looks like this:

```go
regexSearch := anthropic.ToolSearchToolRegex20251119Param{
    Type: anthropic.ToolSearchToolRegex20251119TypeToolSearchToolRegex20251119,
}
```

For `ToolSearchToolBm25_20251119Param`, the value is `anthropic.ToolSearchToolBm25_20251119TypeToolSearchToolBm25_20251119`.

4. **How is tool input parsed?** In a manual loop, meaning one where your code runs the tools and resends the conversation itself, every response block is a `ContentBlockUnion`. Look for a type switch on `block.AsAny().(type)`, and confirm that the `anthropic.ToolUseBlock` case feeds `variant.JSON.Input.Raw()`, the input as a raw JSON string, to `json.Unmarshal`.

5. **What ends the loop?** The response's `StopReason` should be compared with `anthropic.StopReasonToolUse`. Tools run only on that stop reason, because any other stop can cut a tool call off.